For a robotics club's changelog writer, the job is narrow: work with the standard agent tools, read from GitHub, and stay off the open web. The developer wonders whether this takes more than one agent.

A single Claude Managed Agents agent covers it, because `tools` can hold both the built-in toolset and an MCP toolset, meaning the tools of a server declared in `mcp_servers`. In the Ruby SDK:

```ruby
agent = client.beta.agents.create(
  name: "GitHub Assistant",
  model: :"claude-opus-5-6",
  mcp_servers: [{type: "url", name: "github", url: "https://api.githubcopilot.com/mcp/"}],
  tools: [
    {
      type: "agent_toolset_20260401",
      default_config: {permission_policy: {type: "auto"}},
      configs: [
        {name: "web_fetch", enabled: false},
        {name: "web_search", enabled: false}
      ]
    },
    {type: "mcp_toolset", mcp_server_name: "github"}
  ]
)
```

`default_config` makes `auto` the built-in toolset's default permission policy, and `configs` switches off both web tools; enable them only when a job needs the web. Under `auto`, a call with no determination pauses with `evaluated_permission == :ask` and waits for a `user.tool_confirmation` event. GitHub credentials go in a vault.